# How to give a Kubernetes pod a SPIRE token for the Claude API

These steps prepare a pod in a cluster running SPIRE, the reference SPIFFE implementation, to reach the Claude API through Workload Identity Federation. The outcome is a file holding a fresh JWT-SVID (a signed JWT carrying the pod's SPIFFE ID).

**1. Register the workload.** Every workload calling the Claude API needs a registration entry, which maps runtime selectors to a SPIFFE ID. Pods typically use their namespace and Kubernetes service account as selectors.

```bash
# Replace NODE_UID with the node's UID:
#   kubectl get node <node-name> -o jsonpath='{.metadata.uid}'
spire-server entry create \
  -spiffeID spiffe://prod.example.com/ns/inference/sa/worker \
  -parentID spiffe://prod.example.com/spire/agent/k8s_psat/prod-cluster/NODE_UID \
  -selector k8s:ns:inference \
  -selector k8s:sa:worker
```

**2. Record the SPIFFE ID.** It goes into `subject_prefix` on the Anthropic federation rule. An already registered workload needs only this step, not step 1.

**3. Configure spiffe-helper.** This utility talks to the SPIRE Agent socket, requests a JWT-SVID for an audience, saves it to a file and requests another before expiry. Daemon mode is its default, stated explicitly below.

```text helper.conf
agent_address = "/run/spire/sockets/agent.sock"
cert_dir      = "/var/run/secrets/anthropic.com"
daemon_mode   = true

jwt_svids = [{
    jwt_audience       = "https://api.anthropic.com"
    jwt_svid_file_name = "token"
}]
```

The `token` file lands under `cert_dir`.

**4. Wire up the pod.** Add spiffe-helper as a sidecar container, then:

- Create an `emptyDir` volume with `medium: Memory`, which keeps the bearer SVID off the node's disk.
- Mount that volume at `/var/run/secrets/anthropic.com` in the sidecar and in the application container.
- Mount the host's SPIRE Agent socket into the sidecar.
- Set `ANTHROPIC_IDENTITY_TOKEN_FILE=/var/run/secrets/anthropic.com/token` on the application container.